**Q: Where did Hebbia say its product was heading?**

Hebbia's stated vision in its Claude customer case study was a fully autonomous AI knowledge worker. Product Manager Divya Mehta gave a near-term forecast, counted from the time of the case study: "In three months, users will simply drop a folder into Hebbia, and it will orchestrate the analysis, split the document by categories, run all the matrices, and create the final report." Over five years, Hebbia expected AI to evolve to true autonomy and to work alongside humans as a partner in knowledge work. Both timelines were Hebbia's predictions, not reports of features already delivered.